Where are add-ons for AI agents heading? A product manager drafting a strategy memo wants an opinion from someone whose business is linking apps together. Joe Stych, Head of Product Marketing at Zapier, gave one when Anthropic asked him about the plugin and skills architecture of Claude Cowork, the tool that completes tasks autonomously with access to local files. From Zapier's perspective, he said, the architecture was maturing from "connect one app" to "install a workflow." The newer pattern bundles three things: config, skills (reusable instructions for the tool) and actions. Stych added that this direction aligned well with how Zapier thinks about integrations. The product manager can cite it as his view at the time of the interview.